**`metadata.user_id`: naming the person without naming them (Linked billing beta, Python SDK)**

`metadata.user_id` lets Anthropic know which person at a customer's company a request comes from when that request is customer-paid and carries the customer's profile ID. Give it an opaque ID. A name, email address, or phone number never goes there. Linked billing is in beta, and the header is required because the request sends `billing_policy`.

```python
import anthropic

client = anthropic.Anthropic()

message = client.beta.messages.create(
    model="claude-opus-5-6",
    max_tokens=1024,
    messages=[{"role": "user", "content": "Hello, Claude"}],
    betas=["user-profiles-billing-2026-10-01"],
    user_profile_id="uprof_01HV9Z",
    billing_policy={"type": "billing_policy", "bill_to": "user_profile"},
    metadata={"user_id": "u_7c41e9"},
)
```